A developer inherits a recipe-planning app whose backend has called Claude Opus 4.8 since the summer of 2026. She needs to tell her manager whether the model might vanish next month or whether the team has time to plan a move.

Claude Opus 4.8 (`claude-opus-4-8`) was released on May 28, 2026, and its lifecycle status is "Active (legacy)". The model remains available, and its retirement will come no sooner than May 28, 2027. Her app can keep sending requests to it at least until that date.

Anthropic does recommend considering a migration to Claude Opus 5.6, which is the current Opus model. A migration guide describes what changes when moving from Claude Opus 4.8 to Claude Opus 5.6, so she can schedule that work ahead of the earliest retirement date.